Getting a new secret for calling the Claude API takes three moves: log in to the Claude Console (platform.claude.com), go to `platform.claude.com/keys/api-keys`, which is the API keys page, and click **Create key**. Should alternative ways to connect appear at the start of the dialog, the option that moves you on to naming the key is **Somewhere else**. The result is a Developer API key.